A token refresh leaves an application with new OAuth tokens, and the credential kept in its Claude Managed Agents vault (the store for MCP server credentials) can then be rotated to match. Go code needs both IDs for this, in different places than at creation: creating a credential puts the vault ID after the context, whereas rotating puts `credential.ID` there and moves the vault ID into the params. The rotating method is `client.Beta.Vaults.Credentials.Update`. Here `rotated` points to an `anthropic.BetaManagedAgentsMCPOAuthUpdateParams`.

```go
params := anthropic.BetaVaultCredentialUpdateParams{
    VaultID: vault.ID,
    Auth:    anthropic.BetaVaultCredentialUpdateParamsAuthUnion{OfMCPOAuth: rotated},
}
_, err = client.Beta.Vaults.Credentials.Update(ctx, credential.ID, params)
```